The fast decision tree in the Meeting SDK macOS 5-Minute Preflight Runbook maps symptoms in a Zoom Meeting SDK macOS app to causes to check. Its first branch covers 401 and signature errors. For these, the runbook points to the backend signature claims, time skew, or a mismatch in the app credentials. The runbook is part of the partner-built Zoom plugin in the anthropics/knowledge-work-plugins GitHub repository.